When a server exposes an Agent Skill's `SKILL.md` as an MCP resource, it should copy the frontmatter's `name` and `description` values into the resource fields with those same names and label the resource `text/markdown`. For `skill://pdf-processing/SKILL.md`, the resource `name` would be `pdf-processing`. The markdown label is recommended for `SKILL.md` specifically, while a supporting file such as `skill://pdf-processing/scripts/extract.py` gets whichever `mimeType` suits what it contains. These SHOULD-level resource metadata rules belong to SEP-2640 (MCP Skills Extension, created 2026-04-23).